# Life of a Kept Write Grant in Anthropic Sandbox Runtime (Windows, Alpha)

On Windows, Anthropic Sandbox Runtime (`srt`) lets sandboxed commands write to the directories listed in `filesystem.allowWrite`, called roots. The write grant on a root outlasts the session that created it.

**First use.** The root is granted the first time a session uses it. The grant is an access entry that Windows copies to every file below the directory. The time this takes is proportional to the tree, and taking it back costs as long again, which is why srt keeps the grant.

**End of the session.** The library's `reset()` leaves the grant in place. Any `denyRead` or `denyWrite` entries beneath the root are kept along with it.

**Later sessions given the same root.** `initialize()` reads one access list per root. These sessions add deny entries beneath the kept root but do not remove existing ones. Sandboxed programs cannot change the permissions of files they create under the root.

**Sessions not given the root.** Every kept root is tied to an identifier of its own, and only a session given that root carries the identifier in its token. A session in another project therefore cannot write there. It can read there, however: any sandboxed session can read a kept root until the grant is removed, whether or not the root is in its lists. Sessions started by other users of the computer are included, since there is one sandbox account and group per machine.

**Removal.** `windows-uninstall` removes kept grants, and the `srt-win` helper manages them directly:

```
srt-win user status
srt-win acl forget <root>
srt-win acl forget --all
srt-win acl forget --all --force
```

The first command lists the grants, and the next two remove them. The `--force` form handles a root that can no longer be located, such as one on a removed drive, by dropping its record and reporting it.